**Several quick tool calls, at most one memory sync**

A burst of tool calls in a self-hosted Claude Managed Agents session doesn't produce an upload for each call. Memory stores are synced after tool calls, but at most once every 15 s by default. Each pass sends the agent's modified files to Anthropic and writes remote changes into the local working copy. The limit is the sync interval of `EnvironmentWorker`, the SDK worker. Its option is named `memory_sync_interval` (seconds) in Python, `memorySyncIntervalMs` (milliseconds) in TypeScript and `MemorySyncInterval` (a duration) in Go, with a minimum of 5 s.